**Fewer accidental toggles, faster @ mentions**

Roughly 3× faster file suggestions for @ mentions, in git repositories, is one improvement that Anthropic lists for its coding tool Claude Code. Another addresses accidental triggers of the thinking toggle: Tab no longer served as that shortcut, and Alt+T took its place. The version that shipped both the speedup and the new key binding was Claude Code 2.0.72.